**Q: My understanding is that a skill for writing style doesn't really need test cases, but one that extracts data does. Does skill-creator agree?**

It does, broadly. According to the `skill-creator` skill in anthropics/claude-plugins-official, skills with objectively verifiable outputs benefit from test cases, and its examples are file transforms, data extraction, code generation and fixed workflow steps. Skills with subjective outputs, such as writing style or art, often don't need them.

Note the word "often": this is a default rather than a rule. Claude is told to suggest the appropriate default for the type of skill and then let the user decide, so you can still ask for test cases on a writing-style skill.